Several networks can go onto an IP allowlist in one step, because the input accepts a comma-separated series such as `203.0.113.5, 2001:db8::/32`. Press Enter after typing the addresses or ranges, then click **Save** and confirm the change. The button that begins this step of IP allowlisting (beta) has a different label in each product: a Claude Enterprise organization clicks **Add IP range** in claude.ai, while a Claude Platform organization clicks **Add entry** in the Claude Console.